An online bookstore generates product blurbs overnight with a Go job that calls the Claude API. The developer is drafting a list of temporary failures to catch and resend by hand: dropped connections, slow responses, rate limits, server trouble.

The Anthropic Go SDK covers that list for most methods, including `client.Messages.New()`. It automatically retries these failures:

- connection errors
- timeouts
- 408 Request Timeout
- 409 Conflict
- 429 Too Many Requests
- 5xx server errors

By default, the SDK retries up to two times, so a call gets three attempts before the job sees the error. The developer's code then handles what still fails, and `option.WithMaxRetries()` changes the count if the job needs more tries.

This list doesn't apply everywhere. Some create methods, such as `client.Beta.Agents.New()`, are retried only on a 429 response or when the SDK can't connect and never sends the request.